Deleting a review file from an Enterprise Frontier Safeguards (EFS) bucket does not make it vanish right away; only deleting all of its versions does that. Otherwise the file, like one that expired or was overwritten, is held for another `ReviewExpiryDays` days (the CloudFormation parameter for review file lifetime), or no more than 3 days if it is a summary. What remains during that period is a noncurrent version, which is how earlier versions of a case can still be read.